A cookbook author labels her saved recipes and food essays by cuisine, but the labels have drifted, with some missing and some plainly wrong. She keeps the pieces in Reader, where such labels are called tags. Five tools in the Readwise plugin for Claude manage them. reader_list_tags lists the tags. For whole documents, reader_add_tags_to_document puts tags on and reader_remove_tags_from_document takes them off. Highlighted passages have their own pair, reader_add_tags_to_highlight and reader_remove_tags_from_highlight. The split means she can tag an entire essay on fermentation with one tool and tag a single highlighted paragraph inside it with another, then strip a mistaken tag from either level with the matching removal tool.